**Tight prompt budget. Anthropic suggests two system prompt blocks to stop Claude Fable 5.1 from quitting early. Need both?**

Use both when you can, because they work together. The first is an autonomy block, beginning "You are operating autonomously." It instructs the model to skip permission requests for work the user already asked for and to actually perform the next steps it has stated. The second, headed "Delivering work," establishes the user's request as the scope of what must be delivered. When you have to limit prompt length, drop the second and keep the autonomy block, which retains most of the effect on Claude Fable 5.1 by itself.